**I'm new to Claude Code. I keep wanting to ask little "wait, remind me" questions, but I don't want them cluttering up the conversation. Is there something for that?**

There is: the `/btw` command. It asks what Claude Code calls a side question, a question about your current work that isn't added to the conversation history. Type `/btw` followed by what you want to know:

```
/btw what was the name of that config file again?
```

In the terminal, the answer appears in an overlay that you dismiss when you've read it, and the main conversation's history is left as it was. One limit to know from the start is that a side question has no tool access, so it answers only from what is already in context.